A hospital pharmacist has watched colleagues struggle to get urgent supplies, and she wonders whether one person working alone has ever turned a medical shortage into working software that clinicians actually try.

HaemoLink is one such case. It is a mobile app that Sumeet Doshi built to address the crisis of doctors being unable to find blood. According to the description of his session at the Code with Claude event, Doshi shipped HaemoLink "completely solo, with Claude as his build partner."

For the pharmacist, the detail that matters is how far the project had gone. The same description called HaemoLink "a real mobile app currently in active pilot with doctors," meaning that doctors were using it on a trial basis when the session was announced. The combination behind it was one builder, Doshi, working with Claude.